**Trying a schema in the shell with YAML**

A quick test of whether a schema gives the fields you want from Claude needs no SDK code. Describe the whole structured outputs request in YAML, nesting the JSON schema under `output_config`, `format` and `schema` beside `type: json_schema`, and include the model, token limit and messages. The command that takes this body is `ant messages create`, and the JSON comes back in the text content block.

```bash
ant messages create <<'YAML'
model: claude-opus-5-6
max_tokens: 1024
messages:
  - role: user
    content: Is "See you Friday" a question?
output_config:
  format:
    type: json_schema
    schema:
      type: object
      properties:
        is_question: {type: boolean}
      required: [is_question]
      additionalProperties: false
YAML
```